**I maintain dependency manifests for seven languages. What does each need for Anthropic's client-side MCP helpers?**

Those helpers turn an MCP server's tools into runnable tools for a Claude Managed Agents (beta) worker, and they need an MCP SDK installed beside the Anthropic SDK:

| Language | Dependency |
| --- | --- |
| TypeScript | `npm install @modelcontextprotocol/sdk` |
| Go | `go get github.com/modelcontextprotocol/go-sdk` |
| C# | `dotnet add package ModelContextProtocol` |
| Java | `com.anthropic:anthropic-java-mcp` |
| PHP | `composer require mcp/sdk` |
| Ruby | `bundle add mcp faraday event_stream_parser` |
| Rust | `cargo add rmcp --features client,transport-streamable-http-client-reqwest` |

Ruby needs three gems, and Rust needs both feature flags. Installing the dependency doesn't supply the prebuilt `EnvironmentWorker`, which ships only in the Python, TypeScript and Go SDKs.